A `volumes:` line in a Compose file has the host path before its first colon and the container path after it. When self-hosted Claude Managed Agents is upgraded on Docker Compose from 0.15.0 or earlier with your own mounts, the rename from `cma-onprem` to `cma-server` applies to the container path alone. In this example, `extra` stands for a directory of yours:

```yaml
volumes:
  # before: /etc/cma-onprem/extra:/etc/cma-onprem/extra
  - /etc/cma-onprem/extra:/etc/cma-server/extra
```

The left side keeps its name. If you rename the host path too, Docker mounts an empty directory.